A founder whose health startup needs agreements with thousands of doctors and clinics is stuck on the contracting. Each agreement takes negotiation, and her small team cannot keep up. She wants to know whether another company has handed that work to AI agents at real volume.

Curative has. The company is building a national provider network with agents on Claude, and one of those agents handles deals. Curative's deal-making agent negotiates more than 2,000 provider contracts a week.

The story is titled "How Curative is building a national provider network with agents on Claude," and Anthropic lists it under both startups and healthcare and life sciences. For the founder, the useful figures are the scope, a national network, and the pace, 2,000+ contracts negotiated each week by one deal-making agent.